**The 50-times unpack ratio for plugin versions**

The 50-times ratio is a content-scan limit in the Claude Enterprise Plugins API. A version is refused when its files together unpack to more than 50 times the size of the archive that Anthropic stores for it, and Anthropic can change that figure. While content scanning is on, such an upload returns `400` with a `message` saying the files are too repetitive. Remove or shorten the repetitive file, often a log or a data file.